**I've got a role ID already and I'd rather not pull every role just to find it. I'm assuming the Claude Compliance API lets me fetch that one role directly, right?**

Yes, it does. The endpoint is called Get Compliance Role, and it retrieves a single role by its `role_id`:

```
GET /v1/compliance/organizations/{org_uuid}/roles/{role_id}
```

The path needs two values: `org_uuid` for the organization, and `role_id` for the role you want. The organization stays part of the URL even though you are asking about just one role. Compare it with List Compliance Roles, `GET /v1/compliance/organizations/{org_uuid}/roles`, which leaves off the role ID and lists the organization's roles.